A contracts manager at a logistics company is having a new software subscription reviewed, and she wants the last day to cancel stored somewhere it won't be lost once the memo is filed. The commercial-legal plugin in Anthropic's claude-for-legal GitHub repository covers this with a handoff between two skills. Its saas-msa-review skill, which `/commercial-legal:review` loads when it detects a SaaS or subscription agreement, tells Claude to pass the renewal date and the notice window to the renewal-tracker skill once it finds them. The notice window is the period before renewal by which the customer must cancel. The renewal-tracker skill keeps a register of agreements, and the full schema for that register is in `skills/renewal-tracker/references/renewal-register.yaml`.